A Business Associate Agreement (BAA) with Anthropic affects where a company can use Enterprise Frontier Safeguards (EFS, in beta). With a BAA, EFS is not currently available on Amazon Bedrock or on Claude Models on Google Cloud (Google managed). When the company has Legacy Zero Data Retention (ZDR) in addition to the BAA, EFS belongs in a new organization. That company must not confirm its current organization as free of protected health information (PHI), whether in the Verification Portal, Anthropic's application site, or through its account team.